**Is there a Claude plugin for looking up US government contract data?**

Yes. Tango is a plugin listed in the Claude marketplace, and its stated purpose is searching US government contracting data. The listing's one-line description reads "Search for US Government Contracting Data," and the page has an "Add to Claude" link. Tango runs as a server that AI agents can use, and the listing describes the information it supplies as federal procurement competitive intelligence. It offers four tools, among them `search` and `search_opportunities`. The listing is at https://claude.com/marketplace/plugins/tango.